**`tool_use.name: String should have at most 200 characters`**

```text
API Error: 400 ... tool_use.name: String should have at most 200 characters
```

The Claude API returns this error when a tool call in the conversation history carries a name longer than 200 characters. Claude Code v2.1.281 and later avoid it by cutting such a name to 200 characters, both when the response arrives and when a saved conversation is loaded. The call then fails with a `No such tool available` tool error, and the conversation continues without the API error.